`while (batch.ProcessingStatus != "ended")` is the loop condition that holds back result reading in Anthropic's C# example for the Claude Message Batches API. The program does not go straight from `Create` to the results. On each pass it first pauses for 60 seconds with `Task.Delay`, then replaces `batch` with a fresh copy from `Retrieve`, so the next test of the condition sees the latest status.

```csharp
while (batch.ProcessingStatus != "ended")
{
    await Task.Delay(TimeSpan.FromSeconds(60));
    batch = await client.Messages.Batches.Retrieve(batch.ID);
}
```